**Q: Browsing the MCP GitHub org, I keep seeing repos named `ext-auth` and `ext-apps`. Is that one repo per extension, and who gets to create them?**

Those are extension repositories, and each one groups extensions in a specific area rather than standing for a single extension. SEP-2133, the Model Context Protocol (MCP) proposal created on 2025-01-21, defined an extension repository as a repository within the official modelcontextprotocol GitHub organization whose name has the `ext-` prefix, such as https://github.com/modelcontextprotocol/ext-auth. Example areas include auth, transport and financial services. Creating these repositories is at the discretion of the MCP core maintainers. SEP-2133 has Final status and reflects the design as accepted, so later changes would show up in the current MCP specification and its changelog.